**Listing an MCP server's tools from a container**

To ask an MCP server for its tools from Docker without opening a web UI, name the server on the command line as an ad-hoc target. A stdio server is given as a positional command, while an HTTP server is given as `--server-url <url> --transport http`. For an HTTP server, the full command looks like this:

```bash
docker run --rm ghcr.io/modelcontextprotocol/inspector --cli \
  --server-url https://api.example.com/mcp --transport http --method tools/list
```

This uses the MCP Inspector image's CLI mode, selected with the `--cli` flag.